Suppose a developer on Microsoft Foundry wants to add system instructions partway through a Messages API conversation with Claude Opus 5.6. Only one hosting option lists that model for the feature: Microsoft Foundry (hosted on Anthropic). The same is true of the Claude Fable models (5, 5.1 and 5.2) and the Claude Mythos models (5, 5.1 and 5.2). Microsoft Foundry (hosted on Azure) has a shorter list that omits all of them. The hosting option therefore determines which models are supported for mid-conversation system messages, the `role: "system"` entries appended to `messages`.